**What does `published_artifacts_created_count` measure, and can it be bigger than the created count?**

It can't be bigger. In the Claude API's Get Artifact Activity response (`GET /v1/organizations/analytics/artifacts`), each row's `artifacts_created_count` is the number of artifacts created in that bucket on the requested day. `published_artifacts_created_count` counts those same artifacts that have been published, so it never exceeds `artifacts_created_count`.

For Claude Code and Cowork artifacts, published means open to anyone with the link. A Claude Code or Cowork artifact that only named members or the whole organization can open counts toward `is_shared`, but it doesn't meet that definition of published.